The gotchas reference is a file in the month-end-prep skill of Anthropic's small-business plugin, kept at `small-business/skills/month-end-prep/reference/gotchas.md` in the GitHub repository anthropics/knowledge-work-plugins. It lists common mistakes and edge cases in month-end close. Every entry has three parts: the pattern of the mistake, the reason it matters, and a paired Bad / Good example. One entry, for instance, covers flagging split transactions as duplicates.